With a free afternoon ahead, Elena, the operations lead at a publishing house, plans to let editors sign in to Claude through their Microsoft work accounts. She opens the Entra Admin Center, ready to create the application, and wonders whether anything has to happen in Claude first.

One thing does. Single sign-on (SSO) for Claude with Microsoft Entra ID, available on Team plans, Enterprise plans, and Console organizations with a parent organization, lists domain verification as a prerequisite. The organization's domain must be verified in Claude's Identity and access settings before the Entra configuration begins.

Elena's publisher is on a Team plan, so those settings are at claude.ai/admin-settings/identity. A Console organization would use platform.claude.com/settings/identity. The Claude Help Center article "Set up single sign-on" covers the full path, including domain verification. Once the domain is verified, she moves on to Entra.